When does a developer need credentials in hand for Claude Managed Agents? Not while drafting the agent config: an MCP server for GitHub, Linear or Slack can be added to the design before its credential is supplied. The credential becomes necessary at session setup, when a run of the agent is being created, because the call that binds it is `sessions.create()`.